**Term frequency and weighting in BM25**

BM25 (Best Match 25), a lexical search algorithm for RAG (retrieval-augmented generation) systems, counts how often each query term appears across all documents. It then gives higher importance scores to the terms that appear less frequently. In the example from Claude Academy's course "Building with the Claude API", the common word "a" might appear 5 times and receives low importance. The rare term "INC-2023-Q4-011" might appear only once and receives high importance.